To make Claude's reply match a schema from Python, first describe the fields in a class that inherits from Pydantic's `BaseModel`. That class then goes into the request as `output_format`, and the Python SDK call that accepts it is `client.messages.parse()`. This is how the Claude API's structured outputs feature is invoked in Python.

```python
from pydantic import BaseModel

class Classification(BaseModel):
    category: str
    confidence: float
    tags: list[str]
    sentiment: str

client = Anthropic()
feedback_text = "Great product, but the delivery was slow."
response = client.messages.parse(
    model="claude-opus-5-6",
    max_tokens=1024,
    output_format=Classification,
    messages=[{"role": "user", "content": f"Classify this feedback: {feedback_text}"}],
)
```